**Re-serializing a stored conversation that holds thinking blocks**

Suppose an app stores a conversation, and its serializer later writes the JSON with different indentation or with object keys in another order. Thinking blocks from a model with preserved thinking, like Claude Sonnet 5.6, aren't invalidated by that. The Claude API parses the JSON before comparing a block's preceding content (`system`, `tools`, and earlier messages) with the block's record, so layout and key order play no part. This comparison is the prefix check. Actual content edits still fail it, even one changed word in a tool description.